For a home-appliance brand's support chatbot team, a developer writes a chat notification that should fire whenever a teammate is added to a group. Other events arrive steadily, yet the notification stays silent through a week of onboarding, and logins never appear either.

The filter is not at fault. The team works in a linked Claude Console organization with Enterprise Frontier Safeguards (EFS), beneath a Claude Enterprise parent organization that centralizes identity, SSO and SCIM. EFS turned the Compliance API on for the linked organization only. Member sign-ins and group changes count as the parent's activities, so they go unrecorded as long as the parent's Compliance API is off, and `GET /v1/compliance/activities` has nothing to return for them.

The notification depends on the parent enabling the Compliance API. Activity missed while it is off cannot be recovered afterward.